Mei is building an internal editor in which staff open a stored agent note, change it and save. She wants a save to apply only if the note is still the version the person opened, and she needs the exact request shape.

The Claude API's Update a Memory endpoint (beta, memory stores) takes a `precondition` object with two fields. `type` is `"content_sha256"`. The `content_sha256` field holds the expected hash of the stored memory, written as 64 lowercase hexadecimal characters and matching `^[a-f0-9]{64}$`. Typically the value is the `content_sha256` that a prior read or list call returned, so her editor keeps it when the note opens.

```bash
curl https://api.anthropic.com/v1/memory_stores/$MEMORY_STORE_ID/memories/$MEMORY_ID \
    -H 'Content-Type: application/json' \
    -H 'anthropic-version: 2026-10-21' \
    -H 'anthropic-beta: agent-memory-2026-07-22' \
    -H "Authorization: Bearer $ANTHROPIC_API_KEY" \
    -d "{\"content\": \"Edited note\", \"precondition\": {\"type\": \"content_sha256\", \"content_sha256\": \"$EXPECTED_SHA\"}}"
```

A failed condition returns HTTP status 409.